A developer who wants Zoom itself to manage a cloud recording, and does not want a bot to capture raw audio and video, should split the work in two. The bot that joins the meeting is the only part built on the Meeting SDK, while API and webhook skills handle everything about recording. This division of labor comes from the Meeting SDK Bot (Linux) guide in the partner-built Zoom plugin of anthropics/knowledge-work-plugins.